`cma` is both the Helm release name and the Kubernetes namespace of the sandbox chart in self-hosted Claude Managed Agents. The chart's path is `kubernetes/chart`, and the command runs from the top directory of the archive for your server's release:

```bash
helm upgrade cma kubernetes/chart --namespace cma -f cma-values.yaml --wait
```

A first install replaces `upgrade` with `install`. Take care when this command switches an existing Amazon EKS install to `runc`, the standard container runtime. It removes the `gvisor` class, so wait until you're finished with the sessions that use it.